Pet-sitting marketplaces field everything from "what time is drop-off?" to a feeding schedule for four animals with different diets. One developer handles this by writing "be quick" or "be very thorough" into prompts for the Claude API, and has no clear sense of what either phrase costs.

The effort parameter is the proper control. It has levels, and choosing among them is a tradeoff between cost and quality. Effort also interacts with thinking, so an app that configures thinking should consider the two settings together.

Because a single chat with a pet owner can move from trivial to demanding, the developer doesn't have to settle on one level for the whole conversation. Effort can be changed mid-conversation in two ways. The levels, the tradeoffs, the interaction with thinking and both methods are described at `https://platform.claude.com/docs/en/build-with-claude/effort.md`.